# Worked example: an overnight research agent at Nuro

Nuro is a physical AI company developing universal Level 4 autonomous driving technology. It adopted Claude Code in late 2025, and by March no agentic coding tool was more popular there. The team of staff software engineer Kai Zhou uses auto mode, in which a classifier evaluates each action in place of a human approval, to run work that continues after engineers finish for the day.

**The task.** Zhou's team runs long-running research agents that hill-climb the evaluation metrics behind Nuro's autonomous-driving stack. These tasks have a clear, measurable signal that an agent can iterate against on its own.

**The limits.** Auto mode does not run unconstrained at Nuro. The company leans heavily on skills, and engineers deny the most dangerous commands, such as recursive deletes, outright in their settings. The classifier makes its judgment calls inside those guardrails.

**The overnight loop.** An agent can:

1. Study false negatives flagged by the evaluation suite.
2. Draft a proposal.
3. Run experiments.
4. Keep iterating on the results.

**One run.** Zhou described a session this way: "The other day, I kicked off an agent at 10 p.m. and it kept running until 5 a.m.—and it gave me three PRs in the morning." He added, "Only auto mode enables this kind of workload."

**Where else it applies.** The approach extends to any task with a clear evaluation method, because the metric itself tells the agent whether it is improving or regressing. Another Nuro team uses it to shrink the memory footprint of a specific binary.